**Confirming that company-account sign-in works**

Once the identity provider is configured and the sign-in settings are deployed, an administrator needs evidence that Claude Code (v2.1.347 or later) can sign a developer in to the LLM gateway with a company account. The check is to ask a developer to complete the sign-in and then run `/status` in Claude Code. Success shows up as that developer's account name on the line labeled `Gateway sign-in`.